**Q: I'm poking around Anthropic's anthropics/financial-services repo on GitHub. Is there anything that spells out how a report starting coverage on a stock should be laid out?**

Yes. The equity-research vertical plugin contains a skill called initiating-coverage, and that skill includes a file at `assets/report-template.md` titled "Equity Research Initiation Report Template". It provides the structure for a comprehensive equity research initiation report and is meant as a guide when constructing the final document. One rule it marks as critical concerns visuals: all charts, graphs and tables must follow the strict figure numbering conventions used in professional equity research. Tables fall under that rule just as charts and graphs do.